"Do I have to turn something on first?" asks a junior developer on a parking-garage app. She has watched a teammate get SDK-specific help in Claude Code without typing any command, and she wants a way to request that help deliberately.

The help comes from the `claude-api` skill, an Agent Skill with current reference material for the Messages API and Claude Managed Agents (beta). It activates in two ways. The automatic path depends on the code or the request, such as a file that imports an Anthropic SDK or a question about debugging a Claude API call. That explains what her teammate saw.

The manual path is typing `/claude-api` in any environment where the skill is installed. It works alone, with a subcommand, or with prose:

```text
/claude-api
/claude-api migrate
/claude-api help me stream replies in the parking help chat
```